A freelancer is writing a project-tracking agent that calls Notion, and she has been pasting the key into the agent's prompt. She wants the agent to authenticate without seeing the value.

Vaults in Claude Managed Agents (beta) fit this goal. A vault holds one end user's credentials, and an `environment_variable` credential exposes only a placeholder that is replaced at egress, as the request leaves the sandbox. With the Python SDK and an existing `vault`, she creates a header-only credential:

```python
env_credential = client.beta.vaults.credentials.create(
    vault_id=vault.id,
    display_name="Notion API key for sandbox",
    auth={
        "type": "environment_variable",
        "secret_name": "NOTION_API_KEY",
        "secret_value": "ntn_your-secret-here",
        "networking": {
            "type": "limited",
            "allowed_hosts": ["api.notion.com"],
        },
        "injection_location": {"header": True},
    },
)
```

She sent only `header`, yet `env_credential.auth.injection_location` shows `header: True, body: False`. Responses always carry both fields with resolved values. This credential type is not yet supported with self-hosted sandboxes.